**Why a subagent with frontmatter `isolation` ran in the main working directory**

A subagent whose frontmatter sets `isolation` can still end up working in the main session's directory in Claude Code. This occurs in interactive sessions with agent teams enabled, when Claude spawns it from the main conversation and it starts as a teammate rather than a subagent. Only a fork, or `isolation` passed directly on the call, avoids that switch. The trigger is the `name` parameter on the Agent tool call.